**How do I archive a Workspace programmatically with the Claude API?**

*I'm scripting cleanup for our organization. What call retires a Workspace?*

Use the Archive Workspace endpoint of the Claude API. It is a POST request to a path that ends in `/archive`:

```
POST /v1/organizations/workspaces/{workspace_id}/archive
```

Replace `{workspace_id}` with the ID of the Workspace that you want to archive. Against the Claude API, the full URL is `https://api.anthropic.com/v1/organizations/workspaces/{workspace_id}/archive`. The route sits under `/v1/organizations`, and the method is POST, not GET or DELETE. A successful call returns the Workspace object, so your script can inspect the result right away.